Proxy buffering should be turned off for Files API uploads to a self-hosted Claude Managed Agents server. The rule applies to any proxy that passes `POST /v1/files`, the request that clients use to upload images and documents for an agent. The Files API is in preview on self-hosted servers, and its uploads can be large and slow. Disabling buffering isn't sufficient alone: the proxy must also allow 500 MB bodies and 50-minute requests, and its idle timeout must be longer than 10 minutes.